**Composer package name for Claude in PHP**

*Q from a new maintainer:* I inherited a project with an old Anthropic PHP SDK, and named arguments in its streaming calls fail. What is the package called, and which command brings it up to date?

*A:* The Composer package is `anthropic-ai/sdk`. To upgrade, run:

```
composer require "anthropic-ai/sdk"
```

You need v0.5.0 or later, since that is the first version line in which streaming calls such as `$client->messages->createStream(model: ..., maxTokens: ..., messages: ...)` accept named parameters. Installs at v0.4.0 or earlier used one `$params` array instead, and a named-parameter call against them throws `Unknown named parameter $model`.